The failure reason `jwt_kid_not_in_jwks` calls for two checks in order when an Idira Secure Workload Access (SWA) workload uses Workload Identity Federation to call the Claude API. First, open the issuer behind your federation rule and see whether it has the SWA issuer URL or your Kubernetes cluster's; it should have the SWA one. Second, if the URL proves correct, investigate key rotation and caching. The reason appears on the Claude Console's Authentication events tab after a `401` `authentication_error`.